**One built-in helper still shows up**

Oskar configures Claude Code for a small agency and wants developers to see only the team's own skills. He turned on the `disableBundledSkills` setting, which turns off the bundled skills that ship with Claude Code, such as `/batch` and `/loop`. Yet developers can still type `/doctor`.

That is an intended exception. The `/doctor` setup checkup stays typable even when `disableBundledSkills` is on. To hide it, Oskar has two options:

- Set the `DISABLE_DOCTOR_COMMAND` environment variable.
- Add this entry to `skillOverrides`:

```
"doctor": "off"
```

Either one hides `/doctor`. He keeps `disableBundledSkills` on as well, since that setting is what turns off the other bundled skills.